**Q: My plan for re-homing a customer under their other Claude organization is to create a fresh user profile and link that. Sound right?**

No, keep the existing user profile. In Linked billing (Claude Platform OAuth, in beta), the move goes like this:

1. Unlink the customer. Skip this step if they've already unlinked your app on their Linked platforms page.
2. Send them to approve again with the same user profile and the same scope, and have the person approve for the other organization.
3. Replace the earlier `connection_id`, which identifies the record tying their organization to the profile, with the new one. Store the new OAuth tokens too, if you use them.

The profile then reads **Linked** again, now through the other organization. Customer-billed requests are refused between the unlink and the new code exchange.